According to Anthropic, attendees of "Claude for Security Leaders, Level 2" leave with several takeaways. They get a threat model they can correct and reuse on every scan, and a repeatable way to check, rank and assign a scanner backlog. They also get a fix workflow that ends in a tested, reviewed pull request. Finally, they receive a sample Semgrep rule to adapt for their own code and a ranked list of every place the flaw lives in the practice app.